The Avanquest PDF API Extension is a plugin listed in the Claude marketplace at claude.com/marketplace/plugins. It takes the form of an MCP (Model Context Protocol) server, and its role is to let Claude Desktop access PDF tools through the Avanquest PDF API. Its marketplace page, claude.com/marketplace/plugins/avanquest-pdf-api-extension, carries an "Add to Claude" link and names 22 tools, among them `pdf_merge`, `pdf_compress` and `pdf_ocr`.